Claude Code cloud sessions are available on four plans, Pro, Max, Ultra, and Team, and also to Enterprise users who hold a seat that includes Claude Code. One more requirement applies when custom roles govern a user's access. That user needs a role carrying the cloud sessions permission in order to start sessions on Anthropic's infrastructure from the browser, the apps, or the terminal. An Owner adds the permission to one of the user's roles at **Organization settings > Roles**.